`/autofix-pr`, a Claude Code command, got two clearer messages in version 2.1.273. When `gh pr view` fails, it shows gh's own error (sign-in, SAML or rate limit) instead of a generic exit-code line. When GitHub webhook delivery couldn't be set up for the PR (pull request), it says why, for example that there is no linked GitHub account, instead of giving a generic warning.